Yusuf asks Claude to rank news archive clippings by number. His parser splits the reply on a comma followed by a space, and it breaks whenever the numbers arrive packed together.

The Claude Cookbook's retrieval augmented generation guide (July 2024) met both formats. In its recorded Level 3 run, with Claude 3 Haiku generating and Claude 3.5 Sonnet judging, the re-ranker returned indices sometimes without spaces ("0,2,7") and sometimes with them ("0, 4, 7"). The Python function `rerank_results` handled both by splitting on the comma alone and stripping whitespace from each piece:

```python
relevant_indices = []
for idx in indices_str.split(","):
    try:
        relevant_indices.append(int(idx.strip()))
    except ValueError:
        continue  # Skip invalid indices
```

Here `indices_str` is the text that follows the `<relevant_indices>` tag in Claude's reply. The two examples became `[0, 2, 7]` and `[0, 4, 7]`. Pieces that are not integers are skipped.